If a system's rate limits, endpoint names, paging or auth method appear in no official document consulted during a run, Claude is to mark that detail "unknown". Where a community README disagrees with the vendor, the disagreement is reported without being settled. Links are limited to those the run opened, a file the run wrote is named by its path, and effort estimates are marked "provisional" with their assumptions. All of these research rules, headed by a preference for the vendor's and publisher's own documentation, are set by the Claude for Manufacturing plugin's `custom-connector` skill.